**Memo to finance operations: what our Spend Limits API automation can change**

You asked which spending controls in our Claude Enterprise organization can be scripted. The Spend Limits API, which is offered to Claude Enterprise organizations only, writes exactly one kind of limit: the per-user override, a cap attached to a single member. Changes need an Enterprise Admin API key with the `write:spend_limits` scope.

**Company-wide or team-wide changes.** A default for a group, a seat tier or the entire organization can't be written through this API. Someone has to edit those in claude.ai Organization settings.

**Clearing an individual exception.** `DELETE /v1/organizations/spend_limits/{spend_limit_id}` removes the override, and the member then inherits a group, seat-tier or organization default. Please check that such a default exists first. When none of those levels has one, the deletion leaves the member's spend unlimited.

**Members who have asked for more.** Members can file spend limit increase requests, and two calls can give such a member a higher cap:

| Call | Writes the override | Resolves the pending request |
| --- | --- | --- |
| `POST /v1/organizations/spend_limits` | Yes | No |
| `POST /v1/organizations/spend_limit_increase_requests/{id}/approve` | Yes | Yes |

If we set the cap directly, the member's request keeps its pending status, since that endpoint never touches it. When a request is waiting, we should approve it and supply the new cap, which settles both matters in a single call.